The same request succeeds from a freelancer's own organization and fails from her client's. It powers a garden-design planner in which Claude Haiku 4.5 writes planting plans with guidance from Claude Opus 5.6. The client's organization gets `400 invalid_request_error`.

The planner uses the Claude API's advisor tool (beta), where a lower-cost executor model consults a more capable advisor model. Her pairing is valid, so the second cause of this error is the one to check: an advisor that requires data retention, such as Claude Opus 5.6 (`claude-opus-5-6`), returns `400 invalid_request_error` when the organization doesn't meet that requirement. Such an organization should use `claude-opus-5-5` as the advisor:

```json
{
  "model": "claude-haiku-4-5",
  "tools": [
    {"type": "advisor_20260301", "name": "advisor", "model": "claude-opus-5-5"}
  ]
}
```

Only the `model` inside the tool definition changes; the executor remains `claude-haiku-4-5`.